**Which SDKs have reference code for serving skills over MCP?**

Three official Model Context Protocol (MCP) SDKs are named in SEP-2640, the Skills Extension proposal created on 2026-04-23, each with a pull request:

* Python SDK: python-sdk#3485
* C# SDK: csharp-sdk#1856
* Go SDK: go-sdk#1238

The pull requests are in the `modelcontextprotocol` GitHub organization, for example https://github.com/modelcontextprotocol/go-sdk/pull/1238. They are the reference implementations of the extension, which exposes each file of an Agent Skill directory as an MCP resource, conventionally under the `skill://` URI scheme. SEP-2640 has Final status and records the design as accepted, so changes made after finalization do not appear in that list.